**Project names come from child organization keys**

To label the projects in a cross-organization usage or cost report, a developer needs more credentials than the key that produced the report. The report itself can come from a parent organization's key grouped by `claude_project_id` in the beta Usage and Cost Analytics API on Claude Platform (`analytics-usage-cost-2026-08-24`). Names have to be fetched separately, one child organization at a time, using that child's Analytics API key. The reason is that the parent key isn't allowed to call Get Chat Project Usage or Get Project Usage.